**Code review: moving a legacy service from Anthropic Python SDK 0.23.0 to 0.49.0**

The pull request raises the SDK version but leaves these lines unchanged, with `client` as the SDK client:

```python
tokenizer = client.get_tokenizer()
total = client.count_tokens(...)
```

**Comment 1, blocking.** Neither method survives the upgrade. Version 0.39.0 (2024-11-04) removed `client.count_tokens()` and `client.get_tokenizer()` as a breaking change. Their replacement at that release was `client.beta.messages.count_tokens()`, which supports newer models and all content functionality, including images and PDFs.

**Comment 2, blocking.** The build image still runs Python 3.7, and version 0.39.0 also dropped support for it. Please update the interpreter in this change.

**Comment 3.** A code comment still calls tool use a beta. That was accurate for 0.23.0 (2024-04-04), but tool use became generally available, including on third-party platforms, in 0.27.0 (2024-05-30). The upgrade also passes 0.26.0 (2024-05-16), which brought the `tool_choice` parameter, image blocks inside `tool_result.content` and streaming for `tool_use` blocks.

**Comment 4.** The description says that 0.49.0 is needed to stop parallel tool use. Disabling parallel tool use was supported from 0.35.0 (2024-10-04). What 0.49.0 (2025-02-28) added was support for disabling tool calls, so please state which of the two the service needs.

**Comment 5, optional.** At 0.23.0 the service already had image inputs, added in 0.17.0 (2024-03-04). The new version also covers PDF support from 0.38.0 (2024-11-01) and URL source blocks for images and PDFs from 0.48.0 (2025-02-27).